The starter project for the MCP (Model Context Protocol) chatbot in Claude Academy's course "Building with the Claude API", distributed as `cli_project.zip`, is set up in three steps:

1. Add your Anthropic API key to the `.env` file.
2. Install the dependencies with either UV, which is recommended, or pip.
3. Run the starter application to verify that everything works.

The project is written in Python, and the README included with it gives the setup instructions.